**Your own wording in a run's title**

Words from your request can show up in the title of a workflow run or in its stage labels, because the model writes that text. In the Claude Managed Agents beta, where a run executes a program the agent wrote to coordinate agents, the server may also assign the run's title itself. Display code should also expect a `null` description, on the run or a phase, and a phase list with no entries, although the list is never absent. These are the `name`, `description`, and `phases` fields of `workflow_run.created`.